"I made a project in the portal last week. Do I still have to create something else before deploying Claude?" asks a developer working on a crossword-clue generator.

Claude in Microsoft Foundry needs a Foundry resource, the container for security and billing configuration, before any model can be deployed. Creating a Foundry project creates a resource for you, so this developer already has one. In the Foundry portal at ai.azure.com, he can select it, or create a new resource by following Microsoft's instructions.

The point to verify is location: the resource should be in an Azure region where the Claude model he wants is available. He should also write down the resource name, because it fills `{resource}` in endpoints such as `https://{resource}.services.ai.azure.com/anthropic/v1/*`.